**`WorkloadIdentityCredentials` with Okta in the Anthropic Python SDK**

`WorkloadIdentityCredentials` configures Workload Identity Federation for a Python client of the Claude API. It is imported from `anthropic` and passed as `credentials`. Its arguments are a token provider plus the IDs of the federation rule, organization, service account and workspace. Here `fetch_okta_token` is your own function that returns the Okta token as a string. After construction, requests such as `client.messages.create(...)` work as usual.

```python
import os
import anthropic
from anthropic import WorkloadIdentityCredentials

client = anthropic.Anthropic(
    credentials=WorkloadIdentityCredentials(
        identity_token_provider=fetch_okta_token,
        federation_rule_id=os.environ["ANTHROPIC_FEDERATION_RULE_ID"],
        organization_id=os.environ["ANTHROPIC_ORGANIZATION_ID"],
        service_account_id=os.environ["ANTHROPIC_SERVICE_ACCOUNT_ID"],
        workspace_id=os.environ.get("ANTHROPIC_WORKSPACE_ID"),
    ),
)
```